The Claude Code Base Action (`anthropics/claude-code-base-action`), a GitHub Action that runs Claude Code inside workflows, supports Workload Identity Federation as an alternative to a static API key or OAuth token. Authentication happens in two steps. First the action fetches the workflow's GitHub OIDC token, and then the Claude Code CLI trades that token for a short-lived access token. The job needs the `id-token: write` permission for this to work:

```yaml
permissions:
  contents: read
  id-token: write
```